**Servicing one session from inside a sandbox**

Once a sandbox is up, something has to execute the session's tool calls. The work involves building a per-session tool context, running a `SessionToolRunner` (heartbeat, reconcile, event stream, `bash`/`read`/`write`/`edit`/`glob`/`grep` dispatch, result posting) and force-stopping the work item on exit. Skills are also fetched into `/workspace/skills/<name>/`, though the Modal demo's default setup cannot complete this, as the skills API takes only the environment key. A single call, `client.beta.environments.work.worker(...).handle_item()`, does all of it. The Modal and Daytona demos in `anthropics/claude-quickstarts` make that call from identical copies of `sandbox_runner.py`.